**Worked example: define an agent in YAML, keep its ID, list the results**

The goal is a research agent on `claude-opus-5-6`, created through Anthropic's `ant` CLI against the beta Managed Agents API. A multi-line system prompt reads well in a heredoc. Quoting the delimiter stops the shell from expanding anything in the body.

```sh
AGENT_ID=$(ant beta:agents create --transform id -r <<'YAML'
name: Research Agent
model: claude-opus-5-6
system: |
  You are a research assistant. Cite sources for every claim.
tools:
  - type: agent_toolset_20260401
    default_config: {permission_policy: {type: auto}}
    configs:
      - {name: web_fetch, enabled: true}
      - {name: web_search, enabled: true}
YAML
)
```

Both web tools are on because the job is research; an agent without that need should have `enabled: false` on each. The model appears only in the body. Adding `--model` as well would be a mistake, since for object fields like this one the winner between body and flag can depend on the `ant` version.

`--transform id` applies a GJSON path, which selects fields from the JSON response. The `-r` flag (`--raw-output`) drops the quotes around the string, jq-style, leaving a bare ID in `AGENT_ID`.

Next, list the agents:

```sh
ant beta:agents list --transform '{id,name,model}' --format jsonl
```

The path names the fields of a single agent because list commands run it per item. Only `--format raw` would point it at the full page.